**New compliance key covers only part of our company. What decides that?**

*I assumed any Enterprise Admin API key with `read:compliance_activities` would automatically span all of our linked Claude Enterprise organizations. I want the Activity Feed for each of them.*

The scope alone doesn't guarantee that reach. For a new key, the place you create it is what matters: Compliance API scopes extend to all linked organizations only if the key is created at admin.claude.com. Linked organizations are the ones held under the same parent organization.

The rule applies to Compliance API scopes as a set: `read:compliance_activities`, `read:compliance_user_data`, `delete:compliance_user_data` and `read:compliance_org_data`. For one new key that reads the Activity Feed across every linked organization, create it at admin.claude.com. The Compliance API also has to be on for these scopes to work.